# How a security control gets its status in the Compliance API

The Claude API's Compliance API reports an organization's security controls through `GET /v1/compliance/organizations/{organization_id}/security_posture`. Every control in the response carries two result fields. The `rating` is the overall result (`descriptive`, `failed`, `not_attested` or `passed`), and the `status` gives the reason behind that rating.

Controls come in two kinds. Only a person can check a *manual* control. An *automatic* control reads a value from the organization, and that value is usually one of its settings. Not every automatic control is measured against a target: some are checked against a recommended value and others are not.

Where a recommended value exists, it comes from the standard profile. All organizations are rated under that one profile.

Thirteen `status` values are documented, and they can be studied in three groups.

**Comparison with the recommended value:** `passed`, `matches_profile`, `exceeds_baseline`, `review`, `failed` and `failed_check_accepted_risk`.

**Manual controls and their attestations:** `attested_completed`, `attested_accepted_risk`, `not_attested` and `attestation_not_enabled`.

**Informational, inapplicable or unreadable controls:** `descriptive`, `not_applicable` and `not_evaluated`.

Four of these strings (`descriptive`, `failed`, `not_attested` and `passed`) are also `rating` values, so a reader has to note which field a string came from.

The list of 13 is open, and more values can be added. When a client meets a `status` that it does not recognize, it should count that control by its `rating`. The `rating` list can grow as well, and an unknown `rating` is read as not passed.